Four situations can make first-pass privilege calls unreliable: a different forum, a transferred case, multi-jurisdictional production, and a choice-of-law question on privilege. The remedy in each is to run the review again under the controlling forum's rules. The cause is material variation among federal circuits and state courts in waiver doctrine, in the required form of the log, and in the scope of attorney-client privilege and work product. This caution comes from privilege-log-review, a skill in Anthropic's claude-for-legal litigation-legal plugin, which applies only the forum named in its config.